**Where the Bash command appears in a streamed response**

The opening event of a streamed code execution call on the Claude API says which sub-tool is being used, for example `bash_code_execution`, and gives the `server_tool_use` block an `id`. The command itself arrives afterward, in fragments of JSON that the client collects in order. Each fragment sits in a delta shaped like this:

```json
{"type": "input_json_delta", "partial_json": "{\"command\": \"python analyze.py\"}"}
```

With `"stream": true` set, a handler looking for the command reads it from `content_block_delta` events whose delta type is `input_json_delta`.